Moving a C# request from Claude Opus 5 to Claude Opus 5.5, Claude Opus 5.6 or Claude Sonnet 5.6 changes the default effort from `high` to `medium`. On those three models, effort governs how deeply the model thinks. A developer who wants a depth other than the `medium` default states it explicitly, and in the Anthropic C# SDK the place for that value is `OutputConfig.Effort`.